When asking the Claude API for a federation rule's workspace enablements, a client may attach a version string and an array of `AnthropicBeta` values as headers, and neither is mandatory. The string belongs in `anthropic-version`, while the array belongs in `anthropic-beta`. These are the optional headers of `GET /v1/organizations/federation_rules/{federation_rule_id}/workspaces`, the beta endpoint named List Federation Rule Workspaces.